An agency builds support bots for four clients on the Claude API and gives each client a separate workspace, a division of the organization's usage. The engineer sets generous limits on three of them, notices that the numbers sum to more than the agency's overall allowance, and leaves the fourth blank. Two questions follow: does the sum unlock extra capacity, and is the blank one unlimited?

The answer to both is no. Organization-wide limits apply at all times, even when workspace limits add up to a larger figure, so the four bots together remain bound by the organization's spend and rate limits. A workspace with no limits of its own matches the organization's limits. If the engineer wants the fourth client held below that level, that workspace needs an explicit lower limit in the Claude Console.